No file name, no label and no file content appear in the records kept when a Claude Enterprise organization's AI security server rules on an upload. Once the verdict is in, the check keeps neither the file nor the file frame that described it to the server. This is how Inference hooks file checks handle retention. They are a beta capability, limited to some of the uploads made on claude.ai.